# Self-test: configuring a self-hosted Claude Managed Agents server

Decide whether each configuration is correct before reading the answer.

**1. A `foundry` server sets `inference.foundry.resource` and also `inference.foundry.base_url`, because traffic passes through a proxy.**

Incorrect. Only one of the two may be set. The resource name (`CMA_INFERENCE__FOUNDRY__RESOURCE`) leads to the default address, `https://<resource>.services.ai.azure.com/anthropic`. To use the proxy, keep just the base URL (`CMA_INFERENCE__FOUNDRY__BASE_URL`), ending in `/anthropic`.

**2. A `vertex` server sets `inference.region` but omits `inference.project_id`. Its Google credential names a project.**

Correct. `inference.project_id` (`CMA_INFERENCE__PROJECT_ID`) names the Google Cloud project in which calls are made. It is a `vertex`-only setting, and it becomes required when the credential names no project.

**3. On Kubernetes, an operator who has no encryption key deletes `CMA_STORE__CREDENTIALS_ENCRYPTION_KEY` from the Secret that holds the server's keys.**

Incorrect. That variable carries the key that encrypts credentials stored in the database, and the Secret must have the entry even when its value is empty.

**4. A `bedrock` server sets `inference.model_fallback: true` in order to request server-side fallback.**

Incorrect. The setting (`CMA_INFERENCE__MODEL_FALLBACK`) applies only to the `anthropic` provider, where `true` is already the default.

**5. An `anthropic` server keeps `inference.model_fallback` on, although the proxy in `ANTHROPIC_BASE_URL` answers `422` to the `fallbacks` field.**

Workable. Calls that ask for fallback carry that field and the header `anthropic-beta: server-side-fallback-2026-07-01`, and a proxy might reject either one. After a `400` or a `422`, the server sends the call again without them.